**Telling agent updates apart from agent session updates**

An update to an agent and an update to an agent session are logged differently by the Claude Compliance API. If the agent itself was updated on the API platform, the entry from `GET /v1/compliance/activities` names it in `agent_id`, with a value like "agent_01HX...", and has the type `platform_agent_updated`. If an agent session was updated on the API platform, the entry names it in `session_id`, with a value like "session_01HX...", and has the type `platform_agent_session_updated`.